**Parent org, linked orgs: how is Claude Enterprise laid out?** *First week as an admin. People keep saying "the parent" and I nod along.*

There are two levels. A Claude Enterprise organization normally belongs to a parent organization, and one parent can hold several organizations. Those are called linked organizations.

This structure matters when you create an Enterprise Admin API key, because the key's scopes (the permissions it holds) determine which organizations it reaches. Most scopes act only on the organization where you create the key. Keys with Compliance API, group, or audit scopes can reach further. Groups themselves belong to the parent organization, and the linked organizations under it share them.